**Briefing: The Splice MCP Server in Questions and Answers**

**Where is Splice available for Claude users?**
Splice appears on the Claude marketplace at claude.com/marketplace/plugins/splice. From that listing it can be added to Claude, for the purpose of searching Splice's sounds catalog and building stacks, meaning groups of complementary sounds.

**What is the Splice MCP Server, and who is it for?**
It is the server through which Splice's tools are provided, and its intended users are music creators. Splice's marketplace listing characterizes the tools as "discovery and ideation tools" and says that they are backed by Splice's extensive catalog of royalty-free samples.

**How many tools does the listing name?**
It names five. In the order shown under the Tools heading, they are `describe_a_sound`, `create_stack`, `prompt_to_stack`, `share_stack` and `download_asset`.

**Is that list of five final?**
According to Splice's listing, it is expected to grow. The wording is: "More tools will be added over time to the Splice MCP Server that bring more of the capabilities of Splice to your workflows." The five named tools are thus the set shown on the listing, and the further tools are described only as coming over time.

**What kind of audio material do the tools draw on?**
They draw on samples from Splice's catalog, which the Claude marketplace listing describes as extensive and royalty-free.